**Q: Exact Azure CLI command to create the Key Vault key for Claude CMEK?**

This command creates a 256-bit AES key for Claude customer-managed encryption keys (CMEK) in a Premium vault:

```bash
az keyvault key create \
  --vault-name <your-vault-name> \
  --name <your-key-name> \
  --kty oct-HSM --size 256 \
  --ops wrapKey unwrapKey \
  --tags anthropic-org-<ORGANIZATION_UUID>=true
```

The `--ops` flag limits the key to wrapping and unwrapping, and `--tags` adds the organization tag. Replace `<ORGANIZATION_UUID>` with your Anthropic organization ID in lowercase, without the `org_` prefix. Choose a key name that no other key in the vault uses.

For an RSA key, swap out `--kty oct-HSM --size 256`. Use `--kty RSA-HSM --size 3072` in a Premium vault, or `--kty RSA --size 3072` in any vault.